**Decision Guide: Choosing the Safety Oversight Path**

Anthropic's clinical-trial-protocol skill (anthropics/life-sciences repository) structures protocol Section 10.6, Safety Oversight, around a few questions. The answers below are the skill's guidance.

**Is the product a drug?** Then 21 CFR 312 applies. The study needs an Investigational New Drug (IND) submission to FDA, which has a 30-day review and may proceed if there is no hold, along with institutional review board (IRB) approval and informed consent under 21 CFR 50. Unexpected related serious adverse events are reported in 15 days, fatal or life-threatening ones in 7 days. Annual reports cover safety, progress, amendments and investigator's brochure (IB) updates.

**Is it a device?** Then 21 CFR 812 applies, and risk sets the route.
- Significant Risk (SR) covers implants, life-support devices and devices of substantial diagnostic or therapeutic importance. These need a full Investigational Device Exemption (IDE): FDA submission with 30-day review, then IRB approval, plus investigational labeling, annual FDA reports and safety reports.
- Non-Significant Risk (NSR) devices do not meet those criteria. An abbreviated IDE needs only IRB approval with an NSR determination, although FDA may audit.

**Which class is the device?** Class III is usually SR and requires premarket approval (PMA). Class II can be either. Class I is usually exempt unless SR. On the 510(k) pathway, the protocol draws on the predicate device's safety data and justifies a similar profile.

**Does the study need a monitoring board (DSMB or SMC)?** The skill says yes for high-risk studies (mortality or morbidity endpoints), serious toxicities, vulnerable populations, blinded trials with interim analyses, large multi-site trials and NIH-funded studies (risk-based). It says no for low-risk, short-duration or small studies with internal monitoring. In that case the medical monitor or sponsor monitors internally, with periodic safety review and IRB continuing review.